A job queue that holds refused Claude requests for ten minutes before resending them to another model would pay the cache write price on those retries. The credit token that accompanies a refusal expires after 5 minutes, so such a queue should send each retry within that time to get the cache read price instead. The time limit is a rule of fallback credit, available in beta on Claude Platform.